Before drafting a prep doc for an advisor's client review meeting, Claude is told to read a skeleton that fixes the doc's structure. The headings and line labels found there carry over into the finished doc with their wording unchanged. In the Claude for Financial Advisors plugin from Anthropic, this instruction is part of the `/pre-meeting` skill, and the skeleton is the file `templates/pre-meeting-template.md` in that skill's folder.